**Why does the `anthropic` gem have both `client.messages` and `client.beta.messages`? They look like duplicates to me.**

They differ in what they accept. In the Anthropic Ruby SDK, the `betas:` argument, which lists the Claude API beta features that a request turns on, is valid only on `client.beta` methods. The non-beta path, `client.messages.create`, is not a valid place for it. Any request that depends on a beta feature therefore goes through a method such as `client.beta.messages.create`. Task budgets are one example:

```ruby
response = client.beta.messages.create(
  model: :"claude-opus-5-6",
  max_tokens: 16000,
  output_config: { task_budget: { type: :tokens, total: 64_000 } },
  messages: [{ role: "user", content: "Plan the migration" }],
  betas: ["task-budgets-2026-03-13"]
)
```